A developer who commits a Claude API key to a public GitHub repository may find the key deactivated and a detailed email from Anthropic describing the incident. The deactivation is automatic and meant to head off abuse. It follows an immediate notification from GitHub, which scans public repositories for exposed Claude API keys. The arrangement comes from Anthropic's partnership with GitHub through the Secret scanning partner program.